# Dreams in the Claude API: what they are and how they run

A dream is an asynchronous job in the Claude API. It reads two kinds of input, a memory store (ID `memstore_...`) and the transcripts of past sessions (IDs `sesn_...`), and produces a reorganized version of that memory store. You start one with `POST /v1/dreams`, the Create a Dream endpoint, which is in beta and needs `dreaming-2026-04-21` in the `anthropic-beta` header.

The call does not wait for the work to finish. It returns a dream object with `status` set to `pending` and an empty `outputs` array, and the caller polls that dream. Polling can stop at `completed`, `failed`, or `canceled`, because these three statuses are final and never change afterward.

By default a dream leaves its input alone. When a request omits `output_behavior`, the value is `{"type": "create_new"}`: the result goes to a new memory store in the same workspace, which begins as a copy of the input memory store, and the input memory store is not modified.

Every dream object has `type: "dream"` and a unique `id` of the form `drm_...`. Three RFC 3339 timestamps mark its history. `created_at` records creation and is the sort key for lists of dreams, newest first. `ended_at` is `null` while the dream is `pending` or `running` and is set when a final status arrives. `archived_at` is `null` unless the dream has been archived.

The Dreams API is in research preview. Its request and response shapes are volatile and may change without the deprecation period that stable endpoints receive.